Deleting a record through Blackthorn's MCP server for Claude needs an explicit confirm flag, in line with Blackthorn's statement that "Every write is guarded." Users refer to an event by its name, and the server finds the matching Salesforce ID. By Blackthorn's account, nobody is asked for a raw record ID and internal field names are not echoed into the chat. These safeguards are described for Blackthorn Forge MCP.